**Keeping a 50-page contract cached while the question changes**

In a contract review tool, the agreement stays fixed and the question varies, so only the fixed part should be stored for reuse. Put the instructions and then the agreement into the system message as separate text blocks, leave the question in `messages`, and mark the agreement, the final system block. Both system blocks become one cached prefix. The marker is the `cache_control` field of Claude prompt caching, shown in this Messages API request body:

```json
{
  "model": "claude-opus-5-6",
  "max_tokens": 1024,
  "system": [
    { "type": "text", "text": "You analyze legal documents." },
    {
      "type": "text",
      "text": "[Full text of the agreement]",
      "cache_control": { "type": "ephemeral" }
    }
  ],
  "messages": [{ "role": "user", "content": "When can either party terminate?" }]
}
```